# Engineer's notebook: first run of the EFS storage calls in Python

**Entry 1.** I'm scripting customer-owned storage for Enterprise Frontier Safeguards (EFS, beta) with the Claude Admin API and the Python SDK. Our Amazon S3 bucket is registered as an External Storage, which is Anthropic's record of the bucket. Two calls remain, in a fixed order: activate once, then attach to every workspace that needs it.

**Entry 2.** Activation needs the External Storage ID and nothing else, since the request has no body.

```python
client = anthropic.Anthropic()

storage = client.beta.organization.external_storage.activate(
    "estrg_01SDCCSbTxrXDpWc1phhtcfK"
)
print(storage.status.type)
```

Anthropic inspects the bucket, its KMS key and the roles for Sealed Safety Data while this call is running. Mine printed `available`, meaning that everything passed and the bucket is ready to attach.

**Entry 3.** I stopped to confirm which organization my key belongs to. The first successful attach ties the bucket, its name, its KMS key and its IAM roles to that organization, and the tie should be treated as permanent. Selecting a bucket for a workspace in the Claude Console creates the same kind of tie.

**Entry 4.** The attach is a workspace update, `POST /v1/organizations/workspaces/{workspace_id}`:

```python
workspace = client.beta.organization.workspaces.update(
    "wrkspc_01JwQvzr7rXLA5AGx3HKfFUJ",
    inference_data_privacy={
        "safeguards_storage": {
            "type": "external",
            "external_storage_id": "estrg_01SDCCSbTxrXDpWc1phhtcfK",
        },
        "human_review": {"type": "disabled"},
    },
    betas=["efs-2026-10-01"],
)
```

The `human_review` line stays in. EFS needs Anthropic Human Review off, and an API attach doesn't switch it off by itself.

**Entry 5.** The bucket's status is now `active`. I'm not calling it done, because that status doesn't show that the attach has taken effect in the workspace.